Two features in a language-learning app have opposite problems. The grammar explanations are good but cost too much. The essay feedback misses errors that teachers catch. Both run on Claude, and the developer's instinct is to swap models for each.

Claude Platform lets a developer choose the effort level for each request, and effort is one of the levers that exchange cost for intelligence. For the grammar feature, where cost is too high and quality is fine, try lower effort on the model already in use.

The essay feature needs a question answered first: was effort lowered earlier? If so, restore it. If it was never lowered, try the next model tier up at that model's default effort. From lowest to highest cost and capability, the newest models Anthropic measured are Claude Haiku 5.5, Claude Sonnet 5.5, Claude Opus 5.5 and Claude Fable 5.2, so a feature on Claude Sonnet 5.5 would try Claude Opus 5.5.